Federal contract data can be searched from Claude along five lines, each with its own tool. Opportunities go to Search_Federal_Contract_Opportunities and awards to Search_Federal_Contract_Awards. IDVs have Search_Federal_Contract_IDVs, sub-awards have Search_Federal_Contract_Sub_Awards, and contract vehicles have Search_Federal_Contract_Vehicles. This group of five federal contract tools belongs to GovTribe, an integration for searching government procurement and spending data that appears in the Claude marketplace.